**Found injected text inside a tool description we've been sending to Claude. If I delete it, live conversations lose their reasoning. Can I leave it until they end?**

No, remove it now. Preserved thinking on the Claude API normally means leaving a running conversation's `system` and `tools` as last sent, so that its `thinking` blocks still pass the check for an unchanged history. That rule yields for a secret, injected text or personal data you must delete. Take the text out of `system` and `tools` in running conversations too, then delete all thinking blocks in those conversations.

Each block can repeat the text, and you can't read or edit its contents. Setting `prefix_mismatch_behavior` to `"drop_block"` is not enough, because the blocks would remain in your stored history.